For offshore sailors, a passage-planning agent does several lookups with a server tool and then writes a long briefing. The developer adds an output format so that the chart display can parse the result, and wants to know where the turn can now be interrupted and continued.

With Resumable Messages (beta, header `resumption-2026-10-08`), a paused turn continues through a resumption token. Four kinds of request have fewer places to pause: those with an output format, those with a strict tool, those sent to a model that can't continue an incomplete block, and some that set `stop_sequences`. Such a request can pause only directly after a server tool call or a server tool result.

The sailing agent can therefore pause during its lookups, but not midway through the formatted briefing. Its code needs a path for stops that arrive without a token.